**Browsing a skill file does not load the skill**

Suppose a user opens an MCP server's `SKILL.md` in a resource browser, or a generic tool fetches it. The text is ordinary resource content: the Agent Skill gains no approval, no window of the host acting on it begins, and its supporting files acquire no standing. Hosts following SEP-2640, the Final Skills Extension created 2026-04-23, are prohibited from counting that `resources/read` as a load and should pass the content to the model as a normal resource. Loading requires sending the read through the host's verifying, approval-applying skill-loading path.